Errors and stop reasons answer different questions in the Claude Messages API. An error tells you that processing the request failed. A request that succeeds raises a separate question: why did Claude's output end where it did? The answer determines whether the output is ready to use, whether the conversation needs another turn, or whether the call should be retried or sent to a fallback model. Every successful response answers it in the `stop_reason` field.